**Timing a move to Claude Opus 5.6 when zero data retention is needed**

A customer who needs zero data retention on Amazon Bedrock should hold off on switching to Claude Opus 5.6, which requires 30-day retention for accounts that don't qualify otherwise. The signal to upgrade is the AWS account team or the Anthropic account team confirming the account. In the meantime, keep requests on Claude Opus 5.5, whose base Bedrock model ID is `anthropic.claude-opus-5-5`.